**The harness-integrity gate: inputs and exit code**

The harness-integrity gate is a check in the eval scaffold used by `/claude-api hillclimb` to improve Claude-powered apps. Under it, the eval runner computes a hash over itself, any lockfile located beside it or in the directory it is run from, and the files listed in `_state.json.harness_paths`. That hash is compared with the one last recorded using `--approve-harness`. When the two differ, the runner exits with code 2.